`verified_origin: true` next to an `origin` is the one combination in Inference hooks `tool_info` (Claude Enterprise only) that confirms a tool server's address, since Anthropic sets `true` only when it connects to the server itself. `false` signals an unconfirmed origin and nothing more. `origin` consists of scheme, host, and non-default port, may be private or `localhost`, and when absent means unknown, not safe. Tool names and `tool_info.type` can be shared by other tools, so neither justifies an allow verdict alone.